**`ModelGetParams` and `ModelListParams` (Claude Go SDK)**

`ModelGetParams` and `ModelListParams` are the Go SDK's parameter structs for the non-beta Models methods. In the Go SDK for Claude API version `2026-10-21`, both lose the `Betas` field that carried beta headers. Listing models with betas now means calling `client.Beta.Models.List` with the struct `anthropic.BetaModelListParams`.

```go
// Before
page, err := client.Models.List(ctx, anthropic.ModelListParams{
	Betas: []anthropic.AnthropicBeta{beta},
})

// After
page, err := client.Beta.Models.List(ctx, anthropic.BetaModelListParams{
	Betas: []anthropic.AnthropicBeta{beta},
})
```